Firmware tooling at an e-bike maker talks to the Claude Messages API with hand-built HTTP requests. A colleague's Python agent caps its tool loop with `max_iterations`, so the engineer goes looking for where that field belongs in his request body.

It has no place there. `max_iterations` belongs to the tool runner (beta), the SDK helper that runs the loop of API calls and tool executions. The same holds for the runner's other control hooks: `generate_tool_call_response()` / `generateToolResponse()` for inspecting a tool result, and the take-over, in which code denies a call by sending the assistant message and tool results itself. All are SDK helper features, not separate Claude API parameters.

He can adopt the runner in the Python, TypeScript, Java, Go, Ruby, PHP or C# SDK, where helper names vary by language. Otherwise his own loop counts its turns and checks its results.